Four tool identifiers are spelled out in the Claude marketplace entry for Blackthorn's Salesforce events server: `salesforce_soql_query`, `salesforce_sobject_update`, `salesforce_sobject_get` and `salesforce_sobject_create`. All of them carry the `salesforce_` prefix. The entry that names them is Blackthorn Forge MCP for Native Salesforce Event Management, the MCP server through which Claude operates Blackthorn Events live against a Salesforce org.